An agent in the Python Agent SDK that should have its file edits accepted automatically needs the permission mode `"acceptEdits"`. When the goal is for Claude to explore and plan, the mode to pick is `"plan"`. For standard permission behavior, the value is `"default"`. All three strings belong to the `PermissionMode` type and are set through `permission_mode` on `ClaudeAgentOptions`, as in this configuration for an agent that writes code:

```python
from claude_agent_sdk import ClaudeAgentOptions

options = ClaudeAgentOptions(
    system_prompt="You are an expert Python developer",
    permission_mode="acceptEdits",
)
```